**The sandboxed shell's copy of a pinned PAC script**

The sandboxed shell in Claude Desktop on 3P, the isolated environment where the agent's task commands run, gets its own copy of a PAC (proxy auto-configuration) script pinned with `egressProxyPacUrl` on macOS and Windows. The copy comes through a separate download when the sandbox starts. If that download fails or returns something other than a PAC script, such as a sign-in page, the shell connects directly. The download isn't tried again until the sandbox next starts, so quit and reopen Claude Desktop on the affected device once the script is reachable.